**Resuming a Claude Desktop SSH session that stopped**

An SSH session in Claude Desktop can stop partway, and one possible reason is that the Claude Code process on the remote machine ended. There are two ways to pick the work up: the **Try again** button, or a message that says `continue`. Read the error card before choosing, because some versions of its text ask you to send your message again, and then that is the step to take. The card that reports this kind of stop is titled `Session was interrupted`.